Fallback credit is a beta feature of Claude Platform, enabled with the header `fallback-credit-2026-07-01`. It applies when a supported Claude model refuses a request and the application retries that request on a different model. The refusal can carry a credit token. If the retry sends that token, the retry is billed at cache read prices, so the developer avoids paying a second time to cache the same conversation. The price of a cache read depends on the model, so no single figure covers every retry.